**Porting a config from memory: I wrote `"type": "advisor"` and named the tool `"planner"`. Are those values mine to pick?**

No, both strings are fixed. In the Messages API, the advisor tool (in beta) lets the executor, the model that runs your request, consult a stronger advisor model. Its entry in `tools` needs three strings: `type` set to exactly `"advisor_20260301"`, `name` set to exactly `"advisor"`, and `model` holding the advisor's model ID. Only `model` is your choice.

```json
{
  "type": "advisor_20260301",
  "name": "advisor",
  "model": "claude-opus-5-6"
}
```

Three advisor-specific settings are optional: `max_uses`, `max_tokens` and `caching`. Send the beta header `advisor-tool-2026-03-01` with the request as well.